**Q: Uploaded a file with the Claude Files API, got an ID. Where does it go in a Messages API call?**

It goes in a content block, as the `file_id`. The Messages API accepts an uploaded file's ID in three block types: `document` for PDFs and plain text, `image` for images, and `container_upload` for files sent to the code execution tool.

This Python SDK example references an uploaded PDF through a `document` block, where `file_id` holds the `id` from the upload response:

```python
response = client.messages.create(
    model="claude-opus-5-6",
    max_tokens=1024,
    messages=[
        {
            "role": "user",
            "content": [
                {"type": "text", "text": "Please summarize this document for me."},
                {
                    "type": "document",
                    "source": {"type": "file", "file_id": file_id},
                },
            ],
        }
    ],
)
```

An `image` block uses the same `source` shape, with `"type": "file"` and the `file_id`.